An engineer managing digital-signage players asks Claude to read a setup page and inspect a player's operating system. The reply lists both actions, yet no page text comes with it, and she suspects the fetch failed.

The fetch has not started. `web_fetch` is a Claude API server tool, run by Anthropic, while her user-defined `run_command` is a client tool, run by her code. When Claude calls both in one group of parallel tool calls, the client tool goes first. The API returns immediately with `stop_reason: "tool_use"`, and `content` holds the `server_tool_use` block and the `tool_use` block but no fetch result.

Her code should run the command, then send a user message containing only the `tool_result` blocks, keeping the same `tools` array. The API runs the deferred `web_fetch` on that request and lets Claude continue.